# Long-form, action and hybrid minutes compared

According to the board-minutes skill in the corporate-legal plugin of Anthropic's claude-for-legal repository, the hardest part of minutes is deciding how much discussion to capture. The skill settles the question by telling Claude to follow exactly the house format found in the user's seed documents, the sample minutes that serve as the template. It describes three formats.

| Format | What the summary records | Limit |
|---|---|---|
| Long-form narrative | The substance of the discussion: questions raised, information presented, factors the board considered | Individuals are not quoted unless the specific attribution matters legally |
| Action minutes | Only what was presented and what action was taken | No discussion content beyond "the board discussed the matter." |
| Hybrid | Full narrative for major items (acquisitions, financials, significant approvals) | Routine items are action-only |

The format controls the depth of a summary. Where its content comes from is a separate matter, and it depends on whether the user supplied meeting materials.

**With materials.** Claude is told to draw the summary from the slides and the management presentation. The minutes say the board "received and reviewed" the presentation, followed by a summary of what it covered.

**Without materials.** Claude is told to ask for the agenda items verbally, to insert `[PLACEHOLDER — summarize discussion here]` where discussion content belongs, and to flag the gap clearly. The skill forbids fabricating discussion content, so a house format that calls for long-form narrative does not permit Claude to invent a narrative when no slides or presentation exist.